**Q: I'm charting artifact creation over several months with the Claude platform's organization Analytics API. A colleague told me the earlier days leave out anything made in Claude Code or Cowork. Is that right?**

Your colleague is right. In `AnalyticsArtifactActivity`, the object that reports daily artifact creation, Claude Code and Cowork artifacts are counted from 2026-08-17 onward. Days before that date contain claude.ai chat artifacts only. Artifacts are bucketed by canonical MIME type, and those from Claude Code and Cowork report under `text/html`. If your chart crosses 2026-08-17, the `text/html` bucket is where the coverage changes: before that day it can hold only claude.ai chat artifacts, and from that day it also includes Claude Code and Cowork artifacts.